**Tool names in the Glean connector for Claude? I count eight.**

Eight is correct. The Glean connector's Claude marketplace listing names these tools:

- `search`
- `code_search`
- `employee_search`
- `chat`
- `gmail_search`
- `outlook_search`
- `meeting_lookup`
- `read_document`

Five of the eight have "search" in the name, and the other three are `chat`, `meeting_lookup` and `read_document`. Email is split into two tools, one named for Gmail and one for Outlook. Alongside the tool list, the listing describes what the connector does through Glean's Remote MCP server: it searches an organization's connected data sources, finds employees, reads specific documents, accesses emails and looks up meeting details.